**What does "No seat assigned" do to a person on a Claude Team plan? Does it kick them out of the org?**

It doesn't remove them. A member whose tier is "No seat assigned" is still part of your organization, but they lose the ability to use Claude until someone gives them a Standard or Premium seat again. While they're in that state they aren't counted toward your organization's seat limit. The option is meant for taking someone off a seat temporarily, for example while you swap people between seat types within the allocation you already have.